**Delete Workspace Member (Claude API)**

Delete Workspace Member is the Claude API operation that deletes a member of a workspace. It is called with the DELETE method:

```
DELETE /v1/organizations/workspaces/{workspace_id}/members/{user_id}
```

The caller fills in `{workspace_id}` with the ID of the workspace and `{user_id}` with the ID of the user. Among the five operations of the organization Workspace Members resource, this is the only one that uses DELETE; the other four use GET or POST.